Omar buys equipment for a chain of bicycle repair shops. He needs to know which of many online retailers has a particular workstand in stock and at what price, and visiting the stores one after another takes his whole afternoon.

The web agent in the TinyFish plugin for Claude, the tool that automates tasks on websites, can run the same task across many sites in parallel. The TinyFish listing presents this for price comparison and shopping: comparing prices, checking product availability and stock availability, and gathering ecommerce product data and product listings. For Omar, the task is one question about price and stock, put to every retailer side by side. The same parallel approach also gathers job listings and real estate listings.